Pasting a viewer link into team chat seemed like an easy way to let a coworker watch an agent that sorts bird-sighting reports. The coworker's laptop couldn't load it.

The link came from `ant beta:sessions connect --web` (`ant` CLI 1.32.0 or later), which serves the Claude Console's session viewer for a Claude Managed Agents session from a local server on `127.0.0.1`. That server accepts no connections from other machines, and it runs until Ctrl+C is pressed. The viewer has to be opened in a browser on the machine running the CLI. On a machine with no browser, the option is to drop `--web` and use the terminal view.

The page sends requests only to the local `ant` process, which makes the API requests, so credentials never leave the CLI. The printed URL can also be opened just once, within 2 minutes.